It is possible for `claude-fable-5-2` to decline a request and for its fallback, say `claude-opus-4-8`, to decline as well. A "served by" log line would be wrong in that case, even though a fallback ran. With the Claude API's beta `fallbacks` parameter, the sign that every model in the chain refused is `stop_reason: "refusal"` on the final response. This TypeScript logs `response.model` only when that sign is absent and a fallback ran:

```typescript
const iterations = response.usage.iterations ?? [];
const ran = iterations.some((entry) => entry.type === "fallback_message");
if (ran && response.stop_reason !== "refusal") {
  console.log(response.model);
}
```